`"type": "unrestricted"` is the open network policy for a Claude Managed Agents environment, the template that session containers are started from. It goes in the environment's `networking` block:

```json
{
  "networking": {
    "type": "unrestricted"
  }
}
```

Containers get full egress (outbound network access), with one exception: a general safety blocklist still applies. The policy also puts no limit on the `web_search` and `web_fetch` tools. Those two tools should be turned off with `enabled: false` unless the job needs the web.